The Testing Checklist in the Zoom plugin's "AI-Powered Team Chat Bot with LLM Integration" use case, in the anthropics/knowledge-work-plugins GitHub repository, has seven items. Four concern what users see: the bot responds to natural language queries, can create meetings from chat commands, sends meeting details back to Team Chat, and has buttons that trigger appropriate actions. The other three check that LLM intent parsing works correctly, that failed API calls have error handling, and that multi-turn conversations are supported.